**We fixed a permissions grant for a webhook. A unit test of the grant should be enough to close the incident under the On-Call Kit's guidance, shouldn't it?**

No. The deploy-rollout triage reference in Anthropic's On-Call Kit (anthropics/oncall-kit) says to "Verify the fix with the same tools that found the bug," and gives the reason: "A different tool verifying is a different claim." Its fictional incident INC-142 involves this very situation, a webhook rejected with 403 and then repaired with a new grant. The responders there did not rely on a unit test of the grant. They triggered a real deploy from the true entry point and observed it end-to-end until the announcement reached the channel. The reference labels that step verification "through the same door," meaning the door that production traffic uses.